**Worked example: a first project and first issue in Canopy**

The Canopy build plan (`prompts/canopy/BUILD_PLAN.md` in Anthropic's archived riv2025-long-horizon-coding-agent-demo repository) includes a final integration test made of numbered, step-by-step scenarios with sample projects. Scenario 1 follows a first-time user of the JIRA-like app, and several other features of the plan show up along the way.

The user opens Canopy in a fresh state, sees a welcome screen reading "Create your first project", and creates "My First Project" with the key "MFP". Saving leads to an empty project board. The plan's orchestrated entrance rules describe how views arrive: board columns slide up with a 100ms stagger each, and cards on page load stagger by 50ms each. Its loading states are shimmer skeletons, a spinner rotating on a 1s infinite loop, and smooth progress bars.

Next the user clicks "Create issue" or presses C. The plan's "smart features" reduce typing here. The summary field in the create modal is focused automatically, the reporter is set to the current user, and the modal remembers the last used project. The user enters "Set up project structure", picks type Task and priority High, and saves.

The scenario expects the issue in the "To Do" column as MFP-1, which follows from the rule that an issue key is generated from the project key plus a counter. It ends with opening the detail panel and confirming that a markdown description saves and displays correctly.

For later changes, the plan's quick actions apply: clicking the summary edits it inline and clicking away saves it, a dropdown in the card or row changes status, an avatar click reassigns, and a + button in a column header adds another issue.